**Three Kinds of Reconciliation with Claude Cowork at Anthropic**

Reconciliation means checking that two records of the same thing agree. Alice Fong's May 2026 account of Anthropic's finance organization shows Claude Cowork applied to it in three settings.

The first is narrative reconciliation in corporate finance, where words must agree with figures. Fong runs the analysis and pulls the metrics for the quarterly board deck, and she says its numbers are refreshed up to the morning it ships while partners edit their own slides simultaneously. After every update, the commentary has to be rechecked against figures on other slides, and any metric introduced without a definition has to be caught. She used to re-read the whole deck for this. Claude now holds what she calls the "integrity layer," leaving her time for the narrative itself.

The second is ledger and bank reconciliation in accounting. That team uses Claude Cowork to reconcile the GL (general ledger) to subledgers and to perform bank reconciliations. Mismatches, called breaks, are classified, and commentary for the reviewer is drafted as a first pass. The same team runs flux, an analysis of changes in balances, on all three financial statements.

The third belongs to tax and treasury, whose indirect-tax and cash reconciliations run on the same skill pattern as accounting's.

Both of those teams also bring questions to Claude and get answers with sources. Fong says anyone in accounting can ask Claude a question in Slack and get a sourced answer, while tax and treasury has its transfer pricing, R&D credit and nexus questions answered with primary-source citations.